`memory_list`, `memory_read` and `memory_search` are the memory tools that read in Claude Managed Agents on Amazon Bedrock. The other memory tools write, and there are four of them: `memory_write`, `memory_str_replace`, `memory_append` and `memory_delete`. The API reference gives this division in its description of `BetaManagedAgentsMemoryToolName`, the identifier type for memory tools. Note that `memory_delete` is classed with the tools that write.